**How to create a coordinator limited to listed agents (Claude Managed Agents, Python SDK)**

This recipe uses the Claude Managed Agents beta; the Python SDK sets the `managed-agents-2026-04-01` header on these calls. A coordinator is an agent that delegates to a roster of other agents. The `multiagent_20261001` type shown here is not accepted on Amazon Bedrock. Assume `reviewer` and `test_writer` are stored agents and `env` is an environment.

First, save the coordinator:

```python
orchestrator = client.beta.agents.create(
    name="Engineering lead",
    model="claude-opus-5-6",
    system="You coordinate engineering work. Delegate code review to the reviewer and test writing to the test agent. For a change across many files, start a workflow run that reviews them in parallel.",
    tools=[{"type": "agent_toolset_20260401",
            "default_config": {"permission_policy": {"type": "auto"}},
            "configs": [{"name": n, "enabled": False} for n in ("web_fetch", "web_search")]}],
    multiagent={
        "type": "multiagent_20261001",
        "subagents": {
            "type": "enabled",
            "predefined_agents": [
                reviewer.id,
                {"type": "agent", "id": test_writer.id, "version": 4},
                {"type": "self"},
            ],
            "inline_agents": {"type": "disabled"},
        },
        "workflows": {"type": "enabled", "predefined_agents": [reviewer.id],
                      "inline_agents": {"type": "disabled"}},
    },
)
```

The bare `reviewer.id` references the reviewer's latest version, while the test writer is fixed at version 4. Had `version` been left off that reference, it would pin whichever version was latest when the coordinator was saved. Disabling `inline_agents` in both places stops the coordinator from using agents it defines itself.

Dynamic workflows, which handle work with many pieces through workflow runs, are written as enabled, and the last sentence of the `system` prompt says when to start a run.

Second, start a session. Since workflows are on, give it a budget:

```python
session = client.beta.sessions.create(
    agent=orchestrator.id, environment_id=env.id, async_tools={"type": "enabled"},
    budget={"type": "limit", "max_list_cost": {"amount": "2500", "currency": "USD"}},
)
```

The amount is expressed in cents, so `"2500"` sets a limit of $25.